When comparing price lists before an upgrade on the Claude Platform, one line deserves attention. Between Claude Opus 5 and Claude Opus 5.5, token prices fall, and they fall furthest on that line. Between Claude Sonnet 5 and Claude Sonnet 5.5, every other charge is identical while that line is cut in half. It is the cache-read price, paid for prompt tokens served from the prompt cache.